**Why Claude sometimes speaks first after joining a Slack channel**

You invite Claude to a channel, and before anyone assigns work it posts a few suggested tasks drawn from the channel's history. In another channel it joins and posts nothing. That silence is expected if a bot rather than a person added Claude, if the channel is org-shared, or if the channel already has memory. The unprompted message is Claude Tag's intro, which appears when a person first invites Claude.